Nadia has every piece of a live cooking-class call working on its own and now asks what order they should run in once a cook enters, and how a cook exits. The complete Zoom Video SDK for Web example in the partner-built Zoom plugin's video-sdk skill sets the sequence. After `client.join()`, it gets the media stream, sets up event listeners, starts the user's own video and audio, renders that video, and finally renders participants already present.

```javascript
await client.join(topic, signature, userName);
stream = client.getMediaStream();
setupEventListeners();
await stream.startVideo();
await stream.startAudio();
const currentUser = client.getCurrentUserInfo();
const myVideoElement = await stream.attachVideo(currentUser.userId, VideoQuality.Video_360P);
document.getElementById('my-video').appendChild(myVideoElement);
await renderExistingParticipants();
```

`setupEventListeners` and `renderExistingParticipants` are the example's own helper functions, which register `client.on` handlers and attach others' video. To exit, the example's `leaveSession()` function calls `await client.leave()`.